**Where the AWS session token goes when listing Managed Agents sessions**

Three AWS credential values feed the example curl request that lists Claude Managed Agents sessions on Amazon Bedrock (beta): an access key ID, a secret access key and a session token. The first two travel together in curl's `--user` option for Signature Version 4 signing. The session token is not placed in `--user`; it gets a request header of its own, named `x-amz-security-token`:

```bash
-H "x-amz-security-token: $AWS_SESSION_TOKEN"
```

That line completes the credentials in the List Sessions (Amazon Bedrock) example.